# Briefing: Where /alts-brief Stops and What It Offers Next

The /alts-brief skill, published by Anthropic in the Claude for Financial Advisors plugin, prepares an advisor's review of a client's alternative investments. In four situations its instructions tell Claude to name a limit and give the advisor a route onward.

**The advisor wants the entire household.** Whether this is asked outright or the request simply reads that way, the brief states that its coverage is alts only. The full multi-asset drift review and rebalance prep belong to /portfolio-rebalance-review, and the brief points there.

**Content is going to the client.** The skill's product is prep material for the advisor. It is not pre-cleared client communication, so for any part that will be shared with the client directly, Claude recommends a pass through /compliance beforehand.

**The advisor asks to see what a citation rests on.** Claude lists `${CLAUDE_PLUGIN_ROOT}/providers/` and looks for a folder bearing the platform's name. Where one exists, Claude reads all of its files and follows their instructions on showing a cited source. Where the folder is missing, or says nothing on the matter, Claude explains that it can't open the cited material from there, then supplies the citation and link exactly as the brief has them. This request adds nothing to the brief.

**The platforms returned little or nothing.** Follow-up directions in the chat must be ones the run can deliver. A closer look at a fund is valid only for a position that a platform returned, and a sleeve of holdings that came back empty or `NOT CONNECTED` is not offered as something waiting to be shown. With no positions from any platform, the close gets shorter: the directions are replaced by the manual fallback of uploading a statement or export, or pasting position details.